An indie game developer stores player settings as nested JSON in PostgreSQL and keeps each player's badges in an array column. She needs to pull out single values and find players who hold a certain badge. The PostgreSQL reference in the sql-queries skill, from Anthropic's Data Analyst plugin, sets out the operators. `->>` returns a key's value as text, `->` returns JSON and can be chained, and `#>>` follows a path to nested text. For arrays it shows `ARRAY_AGG`, `ANY` and the `@>` operator with an array literal. For plain strings, she can join them with `||` or `CONCAT()` and split them with `SPLIT_PART`.

```sql
data->>'key'  -- text
data->'nested'->'key'  -- json
data#>>'{path,to,key}'  -- nested text

ARRAY_AGG(column)
ANY(array_column)
array_column @> ARRAY['value']

first_name || ' ' || last_name
CONCAT(first_name, ' ', last_name)
SPLIT_PART(str, delimiter, position)
```